**Q: I turned on auto mode in Claude Code, so it should keep working until the whole job is done. Why would I need `/goal` too?**

Auto mode solves a different problem. By itself it approves tool calls inside a single turn, but it never starts a new turn, and Claude stops once it judges the work complete. `/goal` adds a separate evaluator that checks your completion condition after every turn, which means a fresh model decides whether the job is finished, not the model that did the work. The two complement each other: auto mode takes away the per-tool prompts, and `/goal` takes away the per-turn prompts.